**All the Claude Code session links our team shared stopped opening at once. Nobody changed their visibility. What would do that?**

Check the organization-level setting. Links to shared Claude Code sessions stop opening when **Share cloud sessions** is off for the organization, so turning it off affects links that were already sent. The setting is in **Organization settings > Data and privacy**, at claude.ai/admin-settings/data-privacy-controls.

Ask an Owner of your organization to turn **Share cloud sessions** back on. Another sign that it's off is a dimmed **Share** button reading "Sharing is disabled by your organization." The setting is needed for sharing Remote Control sessions as well as cloud sessions.